**When nobody knows yet whether the problem is yours**

An on-call engineer named Dele receives a report that invoices show the wrong currency symbol. The cause could sit in his team's code or in another team's service, and he can't tell from the report. Asking only for a fix covers just one of those cases.

Claude Tag in Slack handles this well when the prompt spells out both outcomes. Dele forwards the report to a channel Claude is in and attaches:

```text
@Claude investigate this. If it's something we can fix, open a draft PR; if not, post who owns it and why it's theirs.
```

The first branch asks for a draft pull request. The second asks for an owner and the reasoning behind that assignment. Because Claude has instructions for each case, Dele gets a useful result whether or not a fix is possible.